**I'm building a phone app in React Native and I want video calls with my own screens, plus chat and recording. I don't want it to look like a regular Zoom meeting. Am I right that the Zoom plugin's React Native Video Sessions use case is meant for this?**

Yes, that matches the situation it targets. The partner-built Zoom plugin for Claude, in Anthropic's `knowledge-work-plugins` repository, lists three conditions for this use case. You need a fully custom user experience rather than the Zoom Meeting UI. You are building iOS/Android apps with the `@zoom/react-native-videosdk` package. You also need helper-based features such as chat, share, recording or transcription.